**Finding skills that cost tokens and never fire**

Diego is a data analyst who collected many skills for Claude Code, some written by himself and some that arrived inside plugins. He suspects half of them have never run, and he has been scrolling through old conversations to check.

The `/skill-doctor` command answers the question directly. Diego types it at the prompt of a Claude Code session on his own machine:

```text
/skill-doctor
```

The report shows what each of his skills costs and how often it gets used. It flags the skills that are in Claude's skill listing but have never been invoked, and skills that come from plugins are included. In an interactive session, the report opens in the **Stats** tab of the `/plugin` manager, so that tab is where Diego reads it.